The Triage skill is the open-source form of Anthropic's "Triage and verify findings" use case, which Claude Security also includes. Anthropic says Claude accepts raw findings from any scanner, reads the surrounding code to confirm exploitability, deduplicates by root cause, and ranks the findings by precondition and impact. The aim is for engineers to work on real issues first.